A developer used to shops that sell boxed goods asks how an inventory count can make sense for a monthly phone plan, which never runs out. The telecom example in Anthropic's anthropics/commerce-agents repository answers in `api/mock_merchant.py`.

The file defines `MockTelecomMerchant`, the `MerchantBackend` built over the same `MockTelecom` that backs the storefront. There, a plan's `stock` is its number of active lines. When a change is staged through `stage_price_update` or `stage_promotion`, that line count goes into `guardrail_notes`, and the portal's plan price moves state how many lines they touch.

Restocking a plan is not allowed: a plan restock raises `ChangeNotApplicable`. Applied changes write back to the storefront, so a plan price applied in the ACME Mobile merchant portal also reaches the customer-facing side.